# Briefing: Where the `view-pdf` Skill Can Load Documents From

**Subject.** `view-pdf` is the skill of the PDF Viewer plugin in the anthropics/knowledge-work-plugins repository on GitHub. It directs Claude to open PDFs in an interactive viewer so that a user can annotate, fill, stamp or sign them. Documents are opened with the `display_pdf` tool, whose `url` parameter takes either a local file path or an HTTPS URL. The skill names three kinds of supported location, and each has its own rule.

**Files on the user's machine.** Local PDFs are supported on one condition: the path has to be under the client's MCP roots. The plugin reaches these files through a local MCP server.

**Papers on arXiv.** An arXiv address containing `/abs/` can be passed as it is, because such URLs are converted to the PDF automatically. The user does not have to look up the PDF link first.

**Other web addresses.** Any direct HTTPS link to a PDF is accepted, and the skill gives bioRxiv, Zenodo and OSF as examples. Here the link must point to the PDF itself. The landing page that describes the document is the wrong address to supply.

**Practical consequence.** The two kinds of web address call for different handling. A researcher who holds an arXiv `/abs/` link and a Zenodo landing-page link can use the first without changes but needs to find the direct PDF link for the second. A third paper saved on disk can be opened by its path, provided that the path sits under the MCP roots.